**Working in curl today. What are the URLs for seeing, adding and removing people in a Claude Enterprise group?**

The Admin API uses two paths for group membership, both under `https://api.anthropic.com`:

- List: `GET /v1/organizations/rbac_groups/{rbac_group_id}/members`
- Add: `POST /v1/organizations/rbac_groups/{rbac_group_id}/members`, identifying the person by `user_id`
- Remove: `DELETE /v1/organizations/rbac_groups/{rbac_group_id}/members/{user_id}`

Listing and adding share a URL and differ only by method, while removal puts the user's ID at the end of the path. Your Enterprise Admin API key needs `read:rbac_groups` to list and `write:rbac_groups` to add or remove.

One exception covers both write operations. For a `scim` group, which your identity provider provisions, membership is managed in that provider, so adding or removing someone through the API returns 400. Listing its members still works.